**Questions and answers: connecting to Zoom over MCP and reading failures**

*What does MCP do in the Zoom plugin for Claude?*
The plugin, a partner-built entry in the anthropics/knowledge-work-plugins GitHub repository, explains that the Model Context Protocol (MCP) "standardizes how AI systems connect to external tools and data sources." Zoom exposes hosted MCP surfaces, and clients discover and call them over that protocol. The plugin's bundled Zoom MCP connectors are defined in its `.mcp.json` file.

*Which authentication model should a developer expect?*
The answer is user OAuth. It is the primary documented path, and the plugin's zoom-mcp skill names it as the expected model for the bundled Zoom MCP servers. The plugin's README asks for bearer tokens to be exported, before the bundled servers are used, for the Zoom surfaces that Claude should use:

```bash
export ZOOM_MCP_ACCESS_TOKEN="your_zoom_user_oauth_access_token"
export ZOOM_DOCS_MCP_ACCESS_TOKEN="your_zoom_docs_mcp_access_token"
export ZOOM_WHITEBOARD_MCP_ACCESS_TOKEN="your_zoom_user_oauth_access_token"
```

*Where can a call go wrong?*
Failures can arise at either of two layers. The first is the MCP protocol layer itself. The second lies beneath it and consists of Zoom API-style failures concerning permissions or resources.

*Which error codes belong to the protocol layer?*
The skill lists three of them: `-32001`, `-32602` and `-32603`.

*How does a client learn of a failure at the second layer?*
An underlying permission or resource failure is surfaced through the MCP response, so the client finds it there.